A team planning how long it can depend on `claude-mythos-5-2` has two dates to work from. November 9, 2027 is the earliest point at which the model can be retired, and November 9, 2026 is when it came out. The model behind those dates is Claude Mythos 5.2, which Claude Platform lists with the status "Active (verification required)", so the team's organization must also be verified by Anthropic to use it.